"Try not to use too many tokens" is a sentence that a developer added to the prompt of a grant-finding agent for community theaters. The Ruby agent gives Claude Opus 5.6 (`claude-opus-5-6`) several lookup tools, and the developer would prefer to state an actual number for the job.

Task budgets, a beta feature of the Claude API, let the request carry that number. The beta name is `task-budgets-2026-03-13`. In the Anthropic Ruby SDK, the budget is a hash with `type: :tokens` and a `total`, nested under `task_budget` inside `output_config`:

```ruby
response = client.beta.messages.create(
  model: :"claude-opus-5-6",
  max_tokens: 16000,
  output_config: { task_budget: { type: :tokens, total: 64_000 } },
  tools: grant_tools,
  messages: history,
  betas: ["task-budgets-2026-03-13"]
)
```

The budget travels alongside `max_tokens`, `tools` and `messages`, all in one call. That call must be `client.beta.messages.create`, because `betas:` is valid only on `client.beta` methods.